Three nearly identical branches clutter the capability lookup in a flower wholesaler's catalog builder. The developer added one per hosting route, expecting that the "revise until it passes the checklist" feature would differ in maturity or model coverage between Anthropic's own API, AWS and Google Cloud.

The feature is outcomes in Claude Managed Agents, where a grader scores the agent's artifact against a rubric and the agent iterates. Its support entry is shared by three platforms: the Claude API, Claude Platform on AWS and Claude Models on Google Cloud (Anthropic managed). The entry reads Managed Agents API, Beta, all models.

For this feature, the lookup can collapse into a single record with those values and the required beta header `managed-agents-2026-04-01`. None of the three routes offers outcomes outside beta.